**I'm seeing "Your admin needs to grant you access" in Claude for Outlook. Same thing as the "approve access" message my coworker got?**

The two look alike but mean different things. "Your admin needs to approve access" concerns the one-time approval to read the mailbox. "Your admin needs to grant you access" means that your organization requires each person to be assigned to Claude, and you are not assigned yet.

To resolve yours, select "Copy request for your admin" and send the copied text to your Microsoft 365 administrator. Once they have assigned you, select "I've been assigned" on the setup screen. Until then, "Continue without mailbox access" lets you use Claude on the email you have open, with features such as triage, search, and free/busy lookups turned off.